**Q: Multitenant app on the Claude Files API. One shared workspace, or split them up?**

Split them: create a separate workspace for each tenant. Files uploaded through the Files API are isolated at the workspace level, and every API key with access to a workspace can access all the files in it. A workspace per tenant gives that tenant's data hard isolation from every other tenant.

Two platforms need a check first. On Claude Platform on AWS and on Claude Models on Google Cloud (Anthropic managed), the cloud provider's IAM (its access control system) decides who can access workspaces. Learn how access works on your platform before you count on workspaces to keep tenants apart there.